Three paragraphs is the most that the executive summary of a draft AI usage policy may run, and the summary covers three things: the policy's function, the people it binds, and the reader's tasks before it comes into effect. That limit is an instruction to Claude in policy-starter, a skill in the ai-governance-legal plugin that Anthropic publishes in its claude-for-legal repository on GitHub.